**I heard declarative file inputs are already part of the MCP spec. Can I rely on SEP-2356 today?**

No, treat it as a proposal. The charter of the Model Context Protocol (MCP) File Uploads Working Group, last changed on 2026-10-21, lists SEP-2356, "Declarative file inputs", with Draft status, so it was not an accepted part of the specification at that point. SEP-2356 is the anchor for what the group plans to specify, which has two parts. One is a minimal mechanism at the schema level for declaring that an input is a file. The other is the wire format used to deliver that file. Getting a SEP of this kind accepted is still one of the group's success criteria.